# How to edit a memory safely with a content hash

An update in the beta Memories API for Claude Managed Agents is unconditional unless it carries a precondition, an optional condition that must hold for the update to apply. The precondition type is `BetaManagedAgentsPrecondition`, and currently its only supported variant is `content_sha256`. These steps use it so that an edit is checked against the content you last read.

1. **Retrieve the memory.** Send a `GET` to the memory's own path, and note its content and `content_sha256`.

   ```
   GET /v1/memory_stores/{memory_store_id}/memories/{memory_id}
   ```

2. **Send the update with a precondition.** Updates use `POST` on that same path. Supply the hash you noted in `content_sha256` within the request's `precondition`. This variant, `BetaManagedAgentsContentSHA256Precondition`, applies the update only if the memory's current content has that hash.

   ```
   POST /v1/memory_stores/{memory_store_id}/memories/{memory_id}
   ```

3. **Check for HTTP status 409.** If the hashes differ, the request fails with that status and an error of type `memory_precondition_failed_error`.

4. **Retrieve again before retrying.** The error does not report the memory's current state. Repeat the `GET` to see the present content and `content_sha256`, then retry the update.

One case succeeds despite a mismatch. When the memory already has exactly the `content` and `path` that the update requests, the request goes through even though the hashes differ.

Deleting uses `DELETE` on the same path, and its counterpart check is `expected_content_sha256`, which produces the same 409 error when it doesn't hold.